A volunteer who organizes a neighborhood plant swap has spent an evening with Claude drafting a one-page flyer in HTML, and now she wants her neighbors to be able to open it in a browser. She has no website of her own.

Build Once AI Pages, a plugin listed in the Claude marketplace, is made for this gap. It publishes and hosts web pages from an AI. According to its listing, one step puts an HTML page or a small static site online at its own address, ready to share. A single flyer fits the first case, and a handful of linked pages would fit the second. To get the plugin, she uses the "Add to Claude" button on its marketplace listing, which opens in a new tab.